Sorted by family, twenty models can work toward a rubric-graded target. Opus has seven: `claude-opus-5-6`, `claude-opus-5-5`, `claude-opus-5`, `claude-opus-4-8`, `claude-opus-4-7`, `claude-opus-4-6` and `claude-opus-4-5-20251101`. Sonnet has `claude-sonnet-5-6`, `claude-sonnet-5-5`, `claude-sonnet-5` and `claude-sonnet-4-6`, and Haiku has `claude-haiku-5-5` and `claude-haiku-4-5-20251001`. Fable contributes `claude-fable-5-2`, `claude-fable-5-1` and `claude-fable-5`, while Mythos contributes `claude-mythos-5-2`, `claude-mythos-5-1`, `claude-mythos-5` and `claude-mythos-preview`. These are the supported models for outcomes in Claude Managed Agents, a beta feature.